Patrons of a public library ask a catalogue assistant about three or four titles at once. The assistant runs `claude-sonnet-5-6` on the Claude Messages API, and it has drifted into looking up one book per reply, so answers arrive slowly. Its backend appends a new user message each time a lookup finishes.

That habit is the likely culprit. Parallel tool use means Claude returns several `tool_use` blocks (tool requests) in one assistant turn. When it stops happening, the most common reason is badly formatted tool results in the conversation history. Giving each `tool_result` block (the answer to a request) its own user message "teaches" Claude to avoid parallel calls.

The developer should collect the results for the whole turn, match each to its request with `tool_use_id`, and send them together in one user message, placed before any text content.